A DevOps lead wants to set up her own tests for how systems are configured, and she knows one legacy server will need to be excused from one of them. Before proposing the Sprinto plugin to her team, she looks for tools that fit.

Among the tools listed for the Sprinto plugin in the Claude marketplace, three deal with checks and monitors:

```
action__ADD_CUSTOM_CHECK
action__ADD_PROGRAMMABLE_MONITOR
action__ADD_MONITOR_EXCEPTION
```

By name, they cover adding a custom check, adding a programmable monitor, and adding an exception to a monitor, the last being the one relevant to her legacy server. The plugin is described as serving authorized organization users. Anthropic's notice on the listing says it cannot verify that a developer's tools will work as intended or that they won't change.